AWS credentials can authenticate a change to a CMEK external key config: curl signs the call with `--aws-sigv4`, takes the access key pair through `--user`, and sends the `x-amz-security-token` and `anthropic-workspace-id` headers. This example sets a new display name.

```bash
curl https://aws-external-anthropic.$AWS_REGION.api.aws/v1/organizations/external_keys/$EXTERNAL_KEY_ID \
    -H 'Content-Type: application/json' \
    -H 'anthropic-version: 2026-10-21' \
    --aws-sigv4 "aws:amz:$AWS_REGION:aws-external-anthropic" \
    --user "$AWS_ACCESS_KEY_ID:$AWS_SECRET_ACCESS_KEY" \
    -H "x-amz-security-token: $AWS_SESSION_TOKEN" \
    -H "anthropic-workspace-id: $ANTHROPIC_AWS_WORKSPACE_ID" \
    -d '{"display_name": "prod-us-key"}'
```

That request form is how the beta Update External Key endpoint is called on Claude Platform on AWS.